**Why won't the MCP Inspector accept `--output-format` on my load test?**

*I assumed I could pick the format of the per-call file with `--output-format`. Also, if my `--output` path turns out to be bad, do I lose the whole run?*

The MCP Inspector CLI refuses `--output-format` together with `--load`, so remove that flag. In a load run, `--output <path>` writes NDJSON, one line per measured call:

```bash
mcp-inspector --cli <server> --method tools/call --tool-name search \
  --load --load-requests 1000 --output calls.ndjson
```

An unwritable file doesn't cost you the summary. The CLI prints the summary first and then exits `1` with `output_write_failed`. A script can therefore see a complete summary on stdout along with a failing exit code, so check the code before relying on the file.